**Summaries are welcome, outgoing mail is not**

The managing partner of a real estate agency likes Claude's morning inbox digests but wants agents to write and file their own correspondence. So far the office relies on a reminder taped to the monitors.

Colette, the agency's administrator, can enforce this through the permissions of Claude's Microsoft 365 connector. For work or school accounts, she revokes three permissions in the Microsoft Entra Admin Center: Mail.Send, Mail.ReadWrite and MailboxSettings.ReadWrite. That blocks sending and forwarding email, working with drafts, moving or labeling messages, and changing categories, inbox rules and automatic replies. Agents should know that draft handling goes away along with sending. The change applies tenant-wide, except to people with permissions granted to them individually, and running admin consent again would add the three permissions back.